The Rust SDK for the Claude API, which Anthropic released in public beta on December 16, 2026, is installed from crates.io. Installing it is the first step to building with the Claude API in Rust, and it takes one command:

```
cargo add anthropic
```

The name passed to `cargo add` in that command is `anthropic`.